Two colleagues run the same script to draft school timetables. It succeeds for one, while the other gets HTTP 403 and asks who is turning her away, Google or Anthropic.

With Claude Models on Google Cloud (Anthropic managed), access is handled by Google Cloud. Each request goes to Google's gateway at `claude.googleapis.com`, which takes three steps in order:

1. It checks the caller's Google Cloud credentials.
2. It checks that the caller holds the IAM permission the request needs. IAM is Google Cloud's system for granting permissions.
3. It forwards the request to Anthropic, which validates it.

A caller without the needed permission is stopped at step 2, where Google Cloud returns the HTTP 403 error. The thing to compare is the two colleagues' Google Cloud permissions, which are granted through IAM roles.